A wedding-planning service lets a hosted agent compare venues over long sessions. Anthropic flagged two messages, and the developer wants to trace each one to its session. The first loads fine, while the second comes back as a 404 error.

On Claude Platform, the beta Safety Cases API reads the messages listed in a Safety Case, the record Anthropic sends for investigation. For a message from a session on Anthropic's Claude Managed Agents service, a successful read has the session's ID in `details.content`. It is found there the same way as in a Transcript file, the file Anthropic writes for a flagged message to the workspace's Case bucket in the organization's own cloud account.

Some of those sessions' flagged messages return a 404 error when read. For the second message, the developer takes the session's ID from the Transcript file in the workspace's Case bucket.